**`effort` in Claude Code skill frontmatter**

`effort` is an optional field in a Claude Code skill's `SKILL.md` that sets the effort level for the rest of the current turn. Its options are `low`, `medium`, `high`, `xhigh` and `max`, and the levels available depend on the model. The field overrides the session effort level, but it does not override the `CLAUDE_CODE_EFFORT_LEVEL` environment variable. In a skill with `context: fork`, which runs in a forked subagent, the value sets that subagent's effort level instead.

```yaml
---
name: my-skill
effort: high
---
```